A developer at a small logistics firm has a .NET console app that prints warehouse pick lists, and she wants Claude to write a short handover note for each shift. Her first plan is to build the HTTP requests by hand. Anthropic publishes an official C# SDK for the Claude API, which supplies a client and typed request classes for this job. It is added to the existing project with one command:

```bash
dotnet add package Anthropic
```

The entry point is the class `AnthropicClient`, which lives in the `Anthropic` namespace, so a file that creates the client needs one `using` line:

```csharp
using Anthropic;

AnthropicClient client = new();
```

From there she sends requests through `client.Messages.Create`, with request types such as `MessageCreateParams` imported from `Anthropic.Models.Messages`.